**A server-side validator for Zoom Phone call handling payloads**

A server-side validator is a check, run on the integration's own server, that rejects malformed call-handling payloads before the call to the Zoom Phone API is made. The phone skill reference in the Zoom Plugin, a partner-built Claude plugin for planning, building and debugging Zoom integrations, advises keeping one. The advice appears among the reference's drift watchpoints, alongside its warnings that enum and action values may evolve and that routing field names differ between docs sections and old implementations.